**Finding out why an NVFLARE job went wrong**

An NVIDIA FLARE (NVFLARE) job that ends with `EXECUTION_EXCEPTION` has given one of several failure signals. The others are losing clients, timing out, stalling, producing suspicious errors, and failing outright. When a user reports such a signal and asks why it occurred, the skill to use from the NVIDIA FLARE plugin for Claude is `nvflare-diagnose-job`.